A fixed-income strategist watches swap curves and currency carry using LSEG data. Down the hall, a corporate development manager prepares company summaries from S&P Capital IQ. Both ask whether Anthropic's financial templates include anything built around the data they already use.

The anthropics/financial-services repository includes two partner plugins, meaning plugins authored by partners and kept under `plugins/partner-built/`. The lseg plugin suits the strategist: it adds bond RV, swap curves, FX carry, options vol and macro-rates monitoring on LSEG data. The sp-global plugin suits the manager: it adds tear sheets, earnings previews and funding digests on S&P Capital IQ.

Data connectors in the repository are MCP servers centralized in the core financial-analysis plugin, which is the plugin to start with. MCP access may require a subscription or API key from the provider.